**`run_subagent` in the Claude orchestration-mode example**

`run_subagent(model, prompt)` is the Python function that executes one subtask in Anthropic's orchestration-mode example for the Claude API, a session-level mode in which the main agent fans work out to parallel subagents through a `Workflow` tool. Every subtask gets its own small nested agent loop with two tools: bash, for checking facts, and `report_findings`, for handing back results. The nested loop uses the main loop's effort level by sending the shared `EFFORT` constant (`"xhigh"` in the example) on each request.

```python
# arguments in each subagent request
output_config={"effort": EFFORT},
tools=[BASH_TOOL, REPORT_TOOL],
```